**Can a workflow run start another run inside it?**

Nesting isn't possible with dynamic workflows, the Claude Managed Agents beta feature that lets an agent write multi-agent programs and start runs of them. Suppose a run has an agent reading one contract in its own thread: that agent has no way to launch a further run to split up its task. Every run in a session is started by a single agent, the one on the session's primary thread.